**Onboarding memo: where `drop_block` is allowed to live**

Welcome to the agent team. One rule in our repository surprises newcomers, so here is the reasoning behind it.

We call Claude Opus 5.5, a model with preserved thinking: the Claude API ties each `thinking` block to the conversation that produced it, and editing an earlier turn invalidates the blocks after the edit. A request field opts into enforcement, with `drop_block` removing invalid blocks and `error` failing the call.

**The rule.** That field stays out of production code until our fixes for history edits have landed. Every request carrying it is enforced, so shipping it early would make each conversation that is already broken lose its reasoning, or fail, all at once.

**Why testing is still easy.** The opt-in works one request at a time. You can replay a captured request with the field set, and live traffic is unaffected.

**What you may send from production.** The preserved-thinking header by itself, with the field unset, yields `thinking_mismatch_allowed` entries that we log to locate edits. The model receives exactly what it would have received anyway. Treat the count as a floor on what `drop_block` would remove. If we move to a model that enforces by default (the 5.6 models, Claude Fable 5.2, Claude Mythos 5.2, or Claude Mythos 5.1 on the Claude API, Vertex and Foundry), this pass stops working, since those requests get a 400.

**Your first ticket.** Nobody has decided that our client-side compaction needs rewriting. Run the eval on the unchanged harness with `drop_block` in the eval runner's configuration only, and record what the current scheme costs. Keep the result: it becomes the before number if we trial the append-only form offered by the `compact-2026-09-04` beta (on-demand compaction).